To crack harder bugs in a video-editing app, a developer raises the effort setting (which trades cost for intelligence) on a Claude Opus 5.5 agent. Every turn resends the whole history at full input price, and the bill jumps.

Prompt caching fits here: repeated prompt tokens are billed as cache reads rather than fresh input. Anthropic re-priced recorded token counts from Claude Opus 5.5 runs on 478 SWE-bench Pro coding problems as though nothing were cached, with every input token at the input price and output unchanged. The cost would have been 2.4 times as high at `low`, 3.3 times at `medium`, 3.8 times at `high`, and 5.4 times at `xhigh` (one run).

The factor rose with each effort level, so skipping the cache cost most at the highest setting. The developer should turn on caching, which cuts spend without touching quality, before trading away effort.